A podcast network emails each show's producer a monthly Claude bill, and the producers reply that a string like `claude_proj_01KGp4eZNug9ri4kE35RSppq` means nothing to them. That string comes from the Usage and Cost Analytics API, whose reports list claude.ai projects as IDs instead of names.

The prefix tells the developer where to look. An ID beginning with `claude_proj_` is resolved through Get Chat Project Usage, an endpoint of the Claude Enterprise Analytics API. No second credential is needed: the Analytics API key that fetched the cost report also works for this call. The developer matches the ID to `project_id` in the response and shows `project_name`. The endpoint can leave a project without a name, so the email template needs a fallback, such as printing the ID.

Grouping by project is in beta, for Claude Enterprise organizations with access to project tags only.